**Q: I tweaked our system prompt, and now some resumed chats on Claude Fable 5.2 come back with a 400. New chats work fine. What's going on?**

The resumed requests are probably failing the prefix check. On Claude Fable 5.2, a request that fails this check is rejected with a 400 error. A stored conversation can fail it when you resume it after changing `system`, `tools`, or one of the earlier messages. A fresh conversation has no earlier turns to be resumed, which fits what you see.

Roll out system prompt edits and tool description changes to new conversations only, and leave existing conversations on the `system` and `tools` values they started with. The same applies when you remove lines from the system prompt.